Priya's scheduling app for dog groomers has paying users who keep coming back, and her co-founder asks whether they are still trying to prove the same thing they were six months ago. Anthropic's guide "The Founder's Playbook: Building an AI-Native Startup" says they are not. In its framing, the MVP (minimum viable product) stage "was about proving your product deserves to exist," while the Launch stage "is about proving your business deserves to grow."

The object of proof moves from the product to the business around it. Priya's returning groomers speak to the first question, whether the app should exist at all. The guide's Launch stage asks a second question, whether the company behind the app deserves to grow, and it sets that stage the goal of turning early traction into a repeatable, sustainable growth engine.